**Q: I sent `user.define_outcome`, the agent kicked off a workflow run, and the run is now paused. Since nothing is executing, shouldn't the outcome get evaluated?**

A pause doesn't unblock it. In Claude Managed Agents (beta), a session with a defined outcome starts no evaluation while a workflow run is open, and "open" covers both a running run and an idle one. A workflow run is the background execution of a program that the agent wrote to run other agents, and it stays open until `workflow_run.status_ended` arrives.

The turn in which the agent reads the run's result can start an evaluation. So seeing no evaluation during an open run is expected behavior.